**Q: Where do I put the rule for which Claude Enterprise limit increase requests get approved automatically? I assumed the list call would mark them for me.**

The rule is your organization's own logic, and it runs in your job between two Spend Limits API steps. First, list pending requests with `GET /v1/organizations/spend_limit_increase_requests`. Next, apply your policy using each request's live `spend_summary`, which shows the member's current effective `amount` and `period_to_date_spend`. One workable policy auto-approves when the current `amount` is below a threshold you set and routes larger caps for manual review. Finally, resolve each request through the approve or deny endpoint. A request carries no requested amount, so your policy or reviewer also has to choose the new cap supplied on approval.